Prednisone at 1 mg/kg/day, tapered over 4-6 weeks while the study intervention is held, is the sample management for Grade 2 pneumonitis. Restarting requires both that the pneumonitis has resolved to Grade ≤1 and that the steroid taper is finished, and the restart is at a reduced dose level. Treatment is discontinued if Grade 2 recurs or if severity is Grade 3-4. This row illustrates the table format for intervention-specific toxicities in the clinical-trial-protocol skill, which drafts preliminary protocols and lives in Anthropic's anthropics/healthcare GitHub repository.